A sector analyst has drafted eight loosely argued reasons to like a medical device stock, most of them without figures, and asks how to tighten the argument. The quality checklist of the initiating-coverage skill, in the equity-research plugin of Anthropic's anthropics/financial-services repository, sets the standard for the investment thesis of an initiation report. The thesis should rest on 3-5 clear pillars, the main arguments that support the view on the stock. Each pillar must be supported with specific data and quantification, and the financial impact of each pillar must be quantified. Catalysts must be identified with timelines. For this analyst, meeting the checklist means narrowing eight reasons to between three and five, attaching data and a financial impact to each, and giving the catalysts timelines.